**create-clips (Descript plugin for Claude)**

`create-clips` is the clipping component of the Descript plugin for Claude. It takes the best moments of a long podcast, interview, or livestream and makes captioned TikToks, Reels, and YouTube Shorts from them. For audio-only podcasts it produces audiograms. The Claude marketplace listing says to use it when someone says "clip this episode".